**`set_messages_params` as a way to read a runner's transcript**

`runner.set_messages_params(...)` is a method on the object returned by `client.beta.messages.tool_runner` in the Anthropic Python SDK. The Claude Cookbook zoom-tool recipe (November 22, 2025) passes it a lambda that copies the runner's current parameters into a dictionary and returns them unchanged. Afterward `snapshot["messages"]` holds the transcript. Appending `final.content`, the content of the message that stopped with `pause_turn`, yields the message list for the next runner.

```python
snapshot = {}
runner.set_messages_params(lambda params, _out=snapshot: (_out.update(params), params)[1])
messages = [*snapshot["messages"], {"role": "assistant", "content": final.content}]
```